Section 2 of the k12-teacher-skills Individual Contributor License Agreement v2.2 is titled "Grant of Copyright License". In it, subject to the agreement's terms and conditions, the Contributor grants a license to Anthropic, PBC and to recipients of software Anthropic distributes. The license is perpetual, worldwide, non-exclusive, no-charge, royalty-free, and irrevocable. It allows them to reproduce, prepare derivative works of, publicly display, publicly perform, sublicense, and distribute the Contributions and such derivative works.